**How Canto is changing its product**

Canto is shifting what it sells as well as how it works, CEO Wain Kellum said in Anthropic's "Voice of the CEO" interview about the company's use of Claude. Thousands of organizations use Canto's digital asset management software to get things done. Kellum said the company is moving toward software that customers simply tell what they want, with many tasks completed without anyone ever asking. He called the internal move to agents the backdrop for this broader change in the product.